**`auto` plus prompting on Claude Sonnet 5.6 and similar models**

Leaving `tool_choice` at `auto` lets Claude determine whether to call a tool, and it is the setting to use on Claude API models that reject forced calls, such as Claude Sonnet 5.6 and Claude Opus 5.6. Say in the prompt when the tool should be used. These models might still answer without calling it, so look for a `tool_use` block (the content block that holds a tool call). In Python, where `response` is the result of `client.messages.create`:

```python
tool_calls = [block for block in response.content if block.type == "tool_use"]
if not tool_calls:
    print("Claude answered without calling the tool")
```